**Our office egress addresses changed and I want a script to push a new IP allowlist. Will the Admin API accept an API key for that?**

With default settings it won't. Replacing the IP allowlist affects how a Claude Console organization is protected, so the Admin API treats it as a sensitive action that needs an access token with the `org:admin` scope. Turning the Compliance API on or off falls under the same rule:

```
POST /v1/organizations/ip_allowlist          (replace the IP allowlist)
POST /v1/organizations/compliance_settings   (Compliance API on or off)
```

Both directions of the Compliance API switch count, enabling as well as disabling. An API key works for sensitive actions only after an admin turns on **Allow API keys to perform sensitive actions**, which also lets anyone holding a leaked key perform them.